**A help desk that asks about the wrong version**

When employees at an architecture firm report a problem with the company's shared Claude plugin, a script stamps the ticket with a version. It asks the Plugins API for the most recent one and assumes that everyone has it. Lately, some tickets describe behavior from the previous release.

A change announced on December 18, 2026 can explain this. Git-synced updates to organization-owned plugins became able to wait for their content scan while members keep the version that they already have. During that wait, the newest version and the served version, the one members actually get, are different.

The script should stamp tickets with the served version, and any other Plugins API code that treats the newest version as served needs the same update. The change was reaching organizations gradually, so a firm that hasn't seen the mismatch should still fix its code.